The Connect GitHub step in Claude Tag setup does one thing: it installs the Claude GitHub App. It grants no repositories. Claude Tag, which is Claude working in Slack channels on Team and Enterprise plans, receives repositories afterward, when they are granted on the Claude Tag admin page. A grant can apply to all of Slack, to one workspace, or to a single channel.